"We run Claude on Google Cloud" was all the client said when it asked an agency for a wedding venue scout that searches approved vendor directories. The agency's developer has to learn which Google Cloud offering that means, because support for web domain restrictions differs between the two.

| Offering | Messages API | Managed Agents |
| --- | --- | --- |
| Claude Models on Google Cloud (Anthropic managed) | Available | Beta |
| Claude Models on Google Cloud (Google managed) | Available | Not listed |

Each listed combination covers all models. On either offering, the scout can use the Messages API and set `allowed_domains` or `blocked_domains` on the `web_search` or `web_fetch` tool in the request. A Managed Agents design, with those fields on the agent toolset and the `managed-agents-2026-04-01` beta header, is listed only for the Anthropic managed offering.